Two gaps surround the start of Claude Platform's record of Anthropic staff viewing your content. Anything written before the feature was switched on lacks guaranteed coverage, although items still inside the retention window might produce events when someone accesses them. After the switch, content might go uncovered for as long as 2 hours. Reliable coverage should be dated from the day Access Transparency was enabled for the organization or workspace.